**Error details types for Claude API External Keys**

`ExternalKeyChangedErrorDetails`, `ExternalKeyInWorkspacePolicyErrorDetails`, `ExternalKeyValidationFailedErrorDetails` and `ExternalKeyValidationTimedOutErrorDetails` are the object types used for the `details` field of errors from the Claude API's External Keys endpoints. Each type contains an `error_code` field holding the code of its error. The shape for the error raised when a key changes during validation is:

```
error_code: "external_key_changed"
  details: ExternalKeyChangedErrorDetails
    error_code: "external_key_changed"
```